An organization's saved value on the Claude for Government Config page can stop applying and later start applying again without the organization owner touching it. The value is ignored during the time a higher level, such as the tenant, enforces its own choice through **Must use this value**, and it returns to effect once that enforcement is lifted. The mechanism behind this is a lock, which keeps lower levels from changing a setting.